Everything at a ski-resort lift-pass startup runs in one Amazon region, and its operations lead would like the snow-report agent's API keys stored with Amazon's secrets service instead of in the agent server's database.

Self-hosted Claude Managed Agents supports AWS Secrets Manager for this. The server's settings file gets a `secret_store` block with three values: the type, the region, and a name prefix set aside for the server.

```yaml
secret_store:
  type: aws_secrets_manager
  region: us-east-1
  prefix: cma-server/prod/
```

With the block in place, each new vault credential's secret is written to AWS Secrets Manager under `cma-server/prod/`, and the server's database keeps a reference only. The lead should settle `region` and `prefix` at the start: if either changes later, the server no longer finds the secrets written before the change, until the old values are put back.